Claude Desktop's own `allowManagedHooksOnly` key is an alternative to the Claude Code managed settings key of the same name. An administrator of Claude Desktop on 3P can set it to `true` to stop the hooks that users add, under two conditions: Claude Desktop is version 20.24353.0 or later, and the device has no Claude Code managed settings. It comes with a side effect, since it also stops the hooks of every plugin. Hooks are actions that run at set points in a session, such as blocking a tool call.